**Side by side: an upload with an expiry and one without**

Suppose a C# program on the Anthropic SDK sends the same PDF to the Claude Files API twice and prints what it gets back.

```csharp
FileMetadata plain = await client.Files.Upload(new FileUploadParams
{
    File = File.ReadAllBytes("doc.pdf"),
});

FileMetadata temporary = await client.Files.Upload(new FileUploadParams
{
    File = new BinaryContent
    {
        Stream = File.OpenRead("doc.pdf"),
        FileName = "doc.pdf",
        ContentType = new("application/pdf"),
    },
    ExpiresInSeconds = 86400,
});

Console.WriteLine($"{plain.ID} {plain.ExpiresAt}");
Console.WriteLine($"{temporary.ID} {temporary.ExpiresAt}");
```

**Content.** The first call assigns a `byte[]`, which converts implicitly to `BinaryContent`, as a `Stream` also would. The second builds the `BinaryContent` itself, which is how `FileName` and `ContentType` get set.

**Lifetime.** Only the second call has `ExpiresInSeconds`. Its 86400 means one day, measured from the moment of upload. Whole numbers from 3,600 to 7,776,000 are accepted, which spans 1 hour to 90 days, so a 30-minute lifetime of 1,800 is out of range.

**Returned metadata.** Each `FileMetadata` has an `ID` for use in messages. `plain.ExpiresAt` is `null`, since that file has no expiry, while `temporary.ExpiresAt` has a value.

**Headers.** Neither call sends a beta header, which needs SDK 12.41.0 or later and is the way to work with expiry. Requests carrying `files-api-2025-04-14` behave differently: the expiry is returned to them only when one is set.

**A limit on the second form.** Setting an expiry doesn't guarantee deletion. Read File expiration in `https://platform.claude.com/docs/en/build-with-claude/files.md` before depending on it for data handling.